**Q: What does an MCP client have to change to handle tools that return arrays or plain numbers?**

Two things, according to SEP-2106, the Model Context Protocol (MCP) proposal created on 2026-01-06. First, the client should accept any JSON value in `structuredContent`, the machine-readable part of a tool result. That covers objects such as `{ "key": "value" }`, arrays such as `[1, 2, 3]`, and primitives such as `"string"`, `42`, `true` and `null`.

Second, it should validate that value against the tool's `outputSchema` if the tool has one. The `outputSchema` is the JSON Schema describing the tool's result, and under this proposal it fully supports JSON Schema 2020-12, so its root can be `"type": "array"`. A client that skips this update still works against servers that return only objects.